**If tres-erp-rule-suggestions finds accounts missing, I have to create them in NetSuite myself, correct?**

Correct. The TRES Finance plugin skill has Claude list the missing accounts with a recommended type for each and ask you to create them manually in your ERP, with NetSuite as its example. After creating them, you refresh the chart of accounts in Tres. Claude then re-fetches the chart of accounts through the tres-finance MCP server with the `integrationAccount` query, which picks up the new accounts:

```graphql
query {
  integrationAccount(isDeleted: false, limit: 500) {
    totalCount
    results { name value type }
  }
}
```